**Effort and thinking on Claude Opus 4.8**

The Claude API offers an effort parameter that sets how much intelligence Claude brings to a request relative to the tokens it spends. Lowering it gives up some capability in exchange for faster responses and lower cost. Claude Opus 4.8 has five levels: `max`, `xhigh`, `high`, `medium`, and `low`. The setting is likely to carry more weight on Claude Opus 4.8 than it did on any earlier Opus model, so an upgrade to this model is a good time to experiment with it actively.

Claude Opus 4.8 follows the chosen level strictly, and the strictness is most visible at the bottom of the range. Running at `low` or `medium`, it confines its work to the request as written and does not go further. That restraint helps latency and cost. The drawback appears when a moderately complex task runs at `low`, where there is some risk of under-thinking.

The two lower levels serve different purposes on Claude Opus 4.8. The `medium` level is good for cost-sensitive products that accept less intelligence in order to use fewer tokens. The `low` level should be kept for short, scoped tasks and for workloads where latency matters and intelligence does not.

Thinking has to be switched on explicitly. On Claude Opus 4.8 it stays off until the request enables adaptive thinking, a mode whose triggering can be steered through the prompt:

```text
thinking: {type: "adaptive"}
```